**Q: Our setup script reads a GitHub token from an environment variable. Should it hand that token to `client.Beta.Agents.New` so the agent can authenticate to its MCP server? We're on Go, Claude Managed Agents.**

No, keep the token out of that call. In Claude Managed Agents (beta, under `client.Beta` in the Go SDK), the agent definition records only which MCP server exists, by name and URL:

```go
MCPServers: []anthropic.BetaManagedAgentsURLMCPServerParams{{
    Name: "github",
    URL:  "https://api.githubcopilot.com/mcp/",
}},
```

The secret for that URL is stored in a vault, a separate object that holds credentials. Your script can create one with `client.Beta.Vaults.New` and add a credential with `client.Beta.Vaults.Credentials.New`. The vault is attached later, when `client.Beta.Sessions.New` creates a session and receives the vault's ID in `VaultIDs`.